Standard tier and Priority Tier on the Claude API differ in how requests are prioritized. Both belong to the legacy service tiers feature.

| | Standard tier | Priority Tier |
| --- | --- | --- |
| Prioritization | Alongside all other requests | Over all other requests |
| Effect | Best-effort availability | Helps minimize "server overloaded" errors, even at peak times |
| Access | Default for all API requests | Existing capacity commitment required |

Since commitments are no longer sold, an organization without one cannot obtain Priority Tier.